**Knowledge gaps and teaching at the learner's level: the case of Rising Academies**

Rising Academies is an education organization founded in Sierra Leone in 2014. Its aim is to improve learning outcomes in the places that need it most, using a blend of high-tech and low-tech learning solutions. When Anthropic published its customer case study on the organization, Rising Academies was working with 1,000 schools across Africa and supporting more than 300,000 students through its programs.

That experience led the organization to a diagnosis. In most educationally disadvantaged regions, many learners move through the curriculum without mastering critical skills, and the resulting knowledge gaps compound over time. Product Manager Owen Henkel tied the problem to class size: students in large classes often receive minimal individual attention, so they meet increasingly complex material before they have the fundamentals. He compared it to "attempting college chemistry without the necessary background knowledge."

Rori, the virtual math tutor that Rising Academies built using Claude, delivers learning matched to a student's actual ability rather than to the student's nominal grade level. Henkel defended the method this way: "There's robust evidence that teaching students at their current level, with practice opportunities and immediate feedback, is highly effective. It's one of the few approaches that consistently works."

The tutor combines pre-written lesson plans with dynamically generated conversations. One of Claude's jobs inside Rori is to evaluate open-ended responses and recognize a correct answer despite varied formatting. According to the case study, accommodating the different ways students express their thoughts and solutions makes the learning experience more effective than traditional multiple choice formats.